**Handling a rejected end-customer ID in your error code**

Code that sends Claude requests on behalf of end customers should be ready for HTTP `400` with the type `invalid_request_error`. You can receive it on any request, not just the first, from Claude Platform on AWS, from the Claude API, from Microsoft Foundry deployments hosted on Anthropic, and from Claude Models on Google Cloud (Anthropic managed). All four verify the customer's `uprof_` ID each time it is sent, and this response is how they report a failed user profile ID check.